**Q: I disconnected an app, so Claude Duet has forgotten everything from it and the access is fully revoked, yes?**

Not entirely. Disconnecting stops new access from that moment and deletes Claude's copy of the app's sign-in token. What Claude Duet already learned from the app stays until you delete your Claude Duet data, which you can do anytime from the settings in the app. To cancel the access at the service's end as well, remove Claude in that service's own settings for connected apps. Connections are also shared: apps you connected to Claude carry over to Claude Duet, Anthropic's proactive agent, and switching an app off in one place switches it off in both.